During a night shift, a site reliability engineer named Omar sees that the service his team hosts to approve or reject Claude requests had a run of errors and then went quiet. He wants to know whether checks were suspended. That service is the organization's Inference hooks endpoint, which Anthropic calls to get an allow or deny answer, and the Compliance API activity feed in the Claude API records this event:

```
GET /v1/compliance/activities?activity_types[]=inference_hooks_circuit_breaker_tripped
```

An `inference_hooks_circuit_breaker_tripped` activity means that the organization's Inference hooks circuit breaker tripped automatically. Calls to the endpoint crossed a failure threshold, and inspection was suspended to protect live traffic. Because the trip is automatic, Omar does not need to look for a colleague who switched inspection off. He looks at why calls to the endpoint kept failing.